While forecasting costs for a tool that repairs broken game configuration files, an indie studio's engineer counts only prompts and file contents. He suspects that letting Claude edit files adds something his spreadsheet misses.

It does. The text editor tool in the Claude API, which lets Claude view and modify text files, needs additional input tokens beyond the base tokens. For version `text_editor_20250728`, the amount depends on the model:

| Models | Additional input tokens |
| --- | --- |
| Claude 4.7 and later models, and Claude Mythos Preview | 974 |
| Claude 4.6 and earlier models | 745 |

A request to `claude-opus-5-6` with `text_editor_20250728` in its `tools` list carries 974 extra input tokens. With `claude-sonnet-4-6`, the same tool adds 745. If the studio moves from a Claude 4.6 model to Claude 4.7 or later, its overhead figure rises from 745 to 974 tokens.